**Decision guide: when to use `/draft-offer` and what to expect from it**

`/draft-offer` is a command in Anthropic's HR plugin, `human-resources`, published in the `anthropics/knowledge-work-plugins` repository. The questions below help decide whether it fits the task and what it will draw on.

**Does the task match the skill's purpose?** The skill lists four uses:
- A candidate has reached the point of receiving an offer.
- A total compensation package of base, equity and signing bonus needs to be put together.
- The wording of the offer letter needs to be written.
- The hiring manager needs negotiation guidance prepared.

Any one of these is a reason to use it.

**Is the plan to quote only base salary?** The skill advises otherwise. Its tips say to include total compensation, on the grounds that candidates weigh the whole package and not only the base figure.

**Is an HRIS connected?** An HRIS is a human resources information system, shown in the skill as `~~HRIS`. When one is connected, the skill directs Claude to fetch comp band data for the role and level, confirm that headcount has been approved, and fill in benefits details automatically.

**Is an ATS connected?** An ATS is an applicant tracking system, shown as `~~ATS`. With that connection in place, Claude is told to take the candidate's details from the application and to update the offer's status in the pipeline.

**Is neither connected?** The command still runs. The plugin's README says that all of its commands work standalone when the user provides context and details.